**A sensible first trial**

Having only ever run one Claude session at a time, Aisha wants to see what several cooperating instances could do for her university lab's analysis code. Her first idea is to have them rewrite the whole plotting module together.

Claude Code's agent teams let a lead session coordinate independent teammate sessions. They are experimental and disabled by default, so she sets `CLAUDE_CODE_EXPERIMENTAL_AGENT_TEAMS=1` in settings.json or her environment. For a newcomer, the better first task has clear boundaries and requires no code writing: reviewing a PR, researching a library or investigating a bug. Such tasks show the value of parallel exploration without the coordination challenges of parallel implementation. Aisha postpones the rewrite and starts with a review:

```text
Spawn three teammates to review PR #142:
- One focused on security implications
- One checking performance impact
- One validating test coverage
Have them each review and report findings.
```